A freelance consultant has just inherited a pet supply brand's Klaviyo account. Before proposing changes, he wants an inventory of how the account's messaging is set up and how its audience is grouped, first as an overview and then item by item.

The Klaviyo plugin in the Claude marketplace has a matching pair of tools for each of three kinds of object, which are flows, lists and segments:

```
get_flows      get_flow
get_lists      get_list
get_segments   get_segment
```

Each pair has a plural name and a singular name, which mirrors his plan of surveying the set and then examining one entry. All six begin with `get_`. Among the 24 tools on the Klaviyo listing, these are the only ones named for flows, lists or segments, while campaigns and profiles also have `create_` tools.